A Bundle listing from the Claude Tag API (beta, Claude Enterprise only) is not a full inventory of where a plugin is attached for Claude in Slack. Bundles load plugins into Claude's sessions, but listing them and reading their plugins can miss other places, including:

- all of Slack
- a Slack workspace
- a Slack channel where an admin or a member added the plugin

Stopping the plugin from loading requires removing it from these places too, and that is done in claude.ai.